**Hooks in Claude Code 2.1.328: when they block, when they stay silent**

Claude Code, Anthropic's agentic coding tool, lets hooks act at named events such as UserPromptSubmit, PermissionRequest and PostToolUse. Version 2.1.328 changed what several hooks see and what follows when they act.

Failure handling came first. Command and HTTP hooks already accepted this setting, and 2.1.328 extended it to `mcp_tool` hooks:

```json
"onFailure": "block"
```

With it, a hook whose call fails blocks the action.

Two changes narrowed what hooks receive. Managed `PostToolUse` hooks stopped firing for calls that were refused before they ran, so such a call produces no log entry, rewrite, block or stop at that hook. `PostToolBatch` gets most of these calls, but they are not marked as refused. In Code Mode, where Claude runs scripts that make tool calls, UserPromptSubmit hooks no longer run on a script's output, and that includes managed ones. Redacting that output is now the job of a PostToolUse hook with `updatedToolOutput`.

Another change concerns rewritten commands. If a PermissionRequest hook rewrites a shell command into one that is excluded from the sandbox, version 2.1.328 runs the rewritten command outside the sandbox.

The release also addressed deferred calls. A hook can defer a tool call, and `claude -p --resume` or `--continue` can run it afterwards. The environment variable `CLAUDE_CODE_DISABLE_DEFERRED_TOOL_RESUME`, added in 2.1.328, lets a host stop those resumed runs from running the deferred call.